**Q: I've asked the fresh Claude all my reader questions for the manual doc-coauthoring test. Are there general questions about the document I should add?**

Yes. Anthropic's doc-coauthoring skill, in the anthropics/skills repository, adds three check questions to its manual Reader Testing. Put them to Reader Claude, the fresh conversation holding your document:

- "What in this doc might be ambiguous or unclear to readers?"
- "What knowledge or context does this doc assume readers already have?"
- "Are there any internal contradictions or inconsistencies?"

Back in the authoring conversation, the skill has Claude ask you what Reader Claude got wrong or struggled with, state that it will fix those gaps, and loop back to refinement for any problematic sections.